**Q: My understanding is that social-content-engine will write a "was X, now Y" sale line whenever I remember a higher old price. Correct?**

That is mistaken. The social-content-engine skill, part of Anthropic's small-business plugin, ties that claim to Shopify data. Claude may write "was X, now Y" in a post only when two conditions hold: Shopify's `compare_at_price` field exists for the item, and its value is genuinely higher than the current price. If `compare_at_price` is missing, or is not higher, the comparison is not allowed. The current price itself comes from `variants[].price`, which the skill has Claude read fresh for every post that names a number.